**Questions and Answers: Windsor.ai for Finance and Subscription Revenue**

*What is Windsor.ai for Finance?*
It is a plugin for Claude, made by Windsor.ai and listed in the Claude marketplace. Working through Windsor.ai, it lets users report on payments, subscriptions and accounting from Claude.

*Which platforms does it cover?*
There are six: Stripe, QuickBooks, PayPal, Xero, Chargebee and Braintree.

*How does a subscription business see its recurring revenue?*
The `/mrr-report` command reports monthly recurring revenue, abbreviated MRR. It also gives new, expansion, contraction and churned MRR, together with active subscriptions.

*Does `/mrr-report` draw on all six platforms?*
Its description names two. The figures come from Stripe or Chargebee.

*What handles a Stripe question about fees or payouts?*
The plugin's stripe skill does. It analyzes Stripe payments and subscriptions through Windsor.ai, and its subjects include charges, revenue, refunds, fees, payouts, balance and invoices. Creating customers and subscriptions is part of the same skill.

*What if revenue has moved and the reason is unclear?*
Explaining a change in revenue is a stated use of finance-analyst, the finance analyst for Windsor.ai that the plugin includes. It is meant for multi-step work across the six platforms, and reconciling payouts with accounting is another example of such work.